At Fatima's company, tickets live in Jira and the team's notes live in Confluence. Before each task she copies the ticket text and the relevant pages into Claude Code, and she has started wondering whether she needs two separate integrations to stop doing that.

One server covers both: mcp-atlassian allows Claude to access Confluence and Jira. It is an MCP server, a program that Claude Code reaches through the Model Context Protocol with its built-in MCP client. Fatima first stops any Claude Code session that is running. Next she runs `claude mcp add` with its two arguments, a server name that can be anything and the command that starts the server. Once she restarts Claude Code, it connects automatically, and Claude can use the server's tools, for instance to read ticket requirements from Jira.